**`BetaUserProfileEnrollmentURL`**

`BetaUserProfileEnrollmentURL` is the object returned by Create Enrollment URL, the beta User Profiles API endpoint `POST /v1/user_profiles/{user_profile_id}/enrollment_url`. It represents a URL meant for the entity that a user profile stands for, and handing it over lets that entity enroll in a program. The endpoint serves Claude Platform on AWS, where the link leads to the Verification Portal; an action URL fills that role on the Claude API.